**`output_tokens_details` in `BetaMessageDeltaUsage` (Claude Platform, beta Messages API)**

`output_tokens_details` is a field of the beta Messages API usage object `BetaMessageDeltaUsage`, and its value is a `BetaOutputTokensDetails` or null. It breaks output tokens down by category as a read-only decomposition meant for observability. One example is the number of billed output tokens spent on internal reasoning, which may have been summarized before being returned. The field does not replace `output_tokens`, which remains the inclusive, authoritative total used for billing.

```
output_tokens: number
output_tokens_details: BetaOutputTokensDetails or null
```